Lenders and partners end up seeing the advertising returns that a business owner is given, which raises the stakes of a line such as "Paid social ROI: 4.2x". An ad platform and a CRM, the system holding customer records, count different things and never agree, so one exact return on investment per campaign cannot be had, and "a single confident figure is fiction." That is the position of the ad-manager skill in Anthropic's Small Business plugin, which uses that 4.2x line as its bad example.